Before debugging an authentication problem in Anthropic's `ant` CLI, find out what it is authenticating with. One command shows the winning credential source and profile, along with an `expires` time and the `Config dir`:

```sh
ant auth status
```

Read the output for diagnosis, and keep it out of pass/fail logic in scripts. Since `ant auth status` does nothing beyond reporting, its exit code isn't a health check.